**Q: Where is the company background and news in a strip profile supposed to come from when I use Anthropic's fsi-strip-profile skill?**

The skill, part of the investment-banking plugin in anthropics/financial-services, lists three primary sources: company filings, investor presentations and the corporate website. For filings it names BamSEC and SEC EDGAR, pointing to "Item 1. Business" and the MD&A (management's discussion and analysis). News is treated as its own category. It draws on press releases from the last 90 days, M&A activity and changes to company guidance.